**Q: As the bookkeeper, I care about what happens afterward. How does a payroll run from payroll-prep get into the books?**

Once the owner has submitted the run, the payroll-prep skill in Anthropic's small-business plugin has Claude post a journal entry to the ledger covering gross wages, employer taxes and any labor allocated to jobs. Claude confirms the amounts match what actually ran rather than what was proposed, since the two differ whenever the owner edited something at the last step. A ledger can be connected and still be unable to take the post if its connector has no journal-write path. In that case Claude says so in one line and hands the balanced entry to the owner or to you to key in.